A marketing analytics team builds an MCP tool that compiles a quarterly campaign report from their private warehouse. On large accounts the job takes about six minutes, and they want to know if Claude can wait that long for one call.

It can't through an MCP tunnel in Claude Enterprise. A tool call there can run for up to 240 seconds, which is four minutes. The figure comes from the size and timeout limits for connectors, which apply to calls through a tunnel.

A six-minute report overshoots that by two minutes, so the tool needs a design in which each call finishes within 240 seconds. The team could, for example, split the work into smaller calls. Shorter calls help in another way too: a call in progress can fail when the tunnel client's connections close, and long calls carry more of that risk.